**A floor-plan checker that makes poor early choices**

An architecture software firm runs an agent that checks hundreds of floor plans against a client's style guide. Its inexpensive model measures and annotates well, but it sometimes picks a clumsy overall approach in the first minute and follows it for an hour. The firm wants a smarter model to weigh in on direction without taking over the job.

The Claude advisor tool, in beta with the header `advisor-tool-2026-03-01`, splits the work into two roles. The executor model is faster and lower in cost; it performs the task and produces the bulk of the tokens. The advisor model has higher intelligence; the executor consults it mid-generation, and it reads the conversation and answers with a plan or a course correction. The executor then resumes the task. One working pair is `claude-sonnet-5` as executor with `claude-opus-5-6` as advisor.